A narrative, slide copy, layout notes and handoff make up what one Agent Skill delivers when a coherent concept needs to become a multi-card organic social carousel. The carousel it produces is described as accessible. This skill is social-carousel-storyboard, and it ships in the Social Posts Skills - Automations.app plugin listed in the Claude marketplace.